`eventVariant.Delta` is the field that links the two type switches used for incremental text in the Anthropic Go SDK. The outer switch selects `anthropic.ContentBlockDeltaEvent` from the events of a Claude API stream. The inner switch inspects that event's `Delta` and selects `anthropic.TextDelta`, whose `Text` field is the new text:

```go
switch eventVariant := event.AsAny().(type) {
case anthropic.ContentBlockDeltaEvent:
	switch deltaVariant := eventVariant.Delta.AsAny().(type) {
	case anthropic.TextDelta:
		print(deltaVariant.Text)
	}
}
```

`event` is the value of `stream.Current()` inside the `for stream.Next()` loop.